**Q: I'm brand new to this and just want something I can paste into a terminal. What's the curl command to pull up an environment straight from Anthropic's API, with no AWS or Google Cloud involved?**

For the Claude API's beta Get Environment endpoint, called directly at `api.anthropic.com`, the command is:

```bash
curl https://api.anthropic.com/v1/environments/$ENVIRONMENT_ID \
    -H 'anthropic-version: 2026-10-21' \
    -H 'anthropic-beta: managed-agents-2026-04-01' \
    -H "Authorization: Bearer $ANTHROPIC_API_KEY"
```

Set two shell variables first. `ENVIRONMENT_ID` is the ID of the environment you want, for example `env_011CZkZ9X2dpNyB7HsEFoRfW`, and `ANTHROPIC_API_KEY` is your API key, which is sent as a bearer token in the `Authorization` header. The other two headers carry the API version and the beta name. A 200 response contains the environment as a JSON `BetaEnvironment` object.